A hotel concierge chatbot built on the Claude API feels slow for the first guest after a quiet night. The same team wonders whether stopping very long tasks early would trim their worst waits. They tried timing a single request over and over and learned nothing about either question.

Each question has its own route in Claude API latency work. A change that acts on the shape of traffic is measured from the logs, which record when requests actually arrived and how long the quiet spells lasted. That suits the first-guest problem, where the candidate fixes are pre-warming, a longer cache duration or keep-alives, all of them billed.

A limit is measured differently, with a count on recorded runs. The team goes through past runs and counts how many the limit would have stopped. That count matters because a stop that fires costs an answer.